The release bot at a video production house prints "upload failed" for every rejected Claude add-on, and the maintainer gets asked why each time. She wants messages that tell colleagues what to fix.

The status codes from `POST /v1/organizations/plugins`, part of the Plugins API for Claude Enterprise organizations, separate several causes:

- `400` can mean that the upload breaks the upload requirements.
- `413` means that the request body exceeds 200 MB.
- `403` comes back when `marketplace_id` points to a member's personal marketplace.
- `404` means that `marketplace_id` is not one of the organization's marketplaces.

For the `404`, the bot should take a valid ID from the list marketplaces endpoint, `GET /v1/organizations/plugin_marketplaces`. For the `403`, it should target an organization-owned `manual` marketplace, since this endpoint creates organization-owned plugins. A colleague who bundles large sample clips and sees `413` needs a smaller request.